The MuleSoft MCP server's tool list in the Claude marketplace extends beyond its policy, control, governance, cost and monitoring tools. Six further tools are listed: `create_scanner`, `create_omni_gateway`, `fetch_services`, `fetch_service_facets`, `get_business_group` and `get_mcp_server_state`. With these, the MuleSoft plugin listing names 24 tools in total for the server. MCP is the abbreviation for Model Context Protocol.